# Worked example: describing a Google Cloud Storage bucket for Anthropic External Storage

The Anthropic Terraform provider, which is in public beta, includes the resource `anthropic_beta_external_storage`. It represents a bucket in an organization's own cloud account, to which Anthropic writes inference data from each attached workspace. A Google Cloud Storage bucket is described in the `gcp` block of `provider_config`, which has three optional string attributes: `bucket_name`, `project_number` and `region`.

```terraform
resource "anthropic_beta_external_storage" "example_beta_external_storage" {
  provider_config = {
    gcp = {
      bucket_name    = "acme-data-01"
      project_number = "<project_number>"
      region         = "us-east5"
    }
  }
}
```

**The name.** `bucket_name` is written without the `gs://` prefix. It has 3 to 63 characters, drawn from lower-case letters, digits and hyphens, with a letter or digit at each end. It can't start with `goog` or contain `google`. The value `acme-data-01` meets these rules, while the following candidates break them:

| Candidate | Rule broken |
|---|---|
| `gs://acme-data` | includes the prefix |
| `Acme-Data` | has upper-case letters |
| `acme-data-` | ends with a hyphen |
| `goog-data` | starts with `goog` |
| `acme-google-logs` | contains `google` |

**The project.** Replace the placeholder in `project_number` with the number of the Google Cloud project that holds the bucket. The project ID is not the value this attribute takes.

**The location.** `region` names the bucket's Google Cloud region, here `us-east5`. It must be one of the single regions that the setup guide lists, because dual-regions and multi-regions aren't supported.

Changing `provider_config` later destroys and re-creates the resource, since it cannot be updated in place.